**Q: We use Microsoft Entra for SCIM with Claude. I changed a group assignment ten minutes ago and nothing has happened. Is it broken?**

Probably not. Microsoft Entra pushes SCIM changes only every 40 minutes, so when Entra is your Identity Provider, provisioning changes can take a while to appear in Claude or Claude Console. SCIM directory sync is the mode that provisions and deprovisions users automatically based on assignments in your Identity Provider. Ten minutes is well inside Entra's 40-minute cycle, so allow time for the next push before you treat the missing change as a fault.